A form in the Claude Console asks for a subject, an audience and a scope, and the developer of a museum audio-guide service has left all three blank. She is wiring Claude to an exhibits MCP server on Kubernetes.

She is setting up programmatic access for MCP tunnels on Claude Platform (research preview) with the Anthropic Helm chart. Workload Identity Federation needs the cluster's OIDC issuer registered, plus a federation rule. For release `mcp-tunnel` in namespace `mcp-tunnel`, the rule takes these values:

| Field | Value |
| --- | --- |
| Subject | `system:serviceaccount:mcp-tunnel:mcp-tunnel-setup` |
| Audience | `api.anthropic.com` |
| Scope | `workspace:manage_tunnels` |

The subject names the ServiceAccount that the chart's setup component runs under. That name follows Helm's `fullname` convention, so under any other release name she should check it before creating the rule:

```bash
helm template <release> ... | grep -A2 'kind: ServiceAccount'
```